Code sessions in Windows Subsystem for Linux (WSL) work with in-app AWS sign-in for Claude Desktop on 3P with Amazon Bedrock in Claude Desktop 20.10192.0 or later. A version older than that can refuse to start these sessions. Claude Code running inside the WSL distribution reads the AWS credentials file from the Windows drive. The distribution therefore has to mount that drive, which is what it does by default.